**Checking out a pull request for a Claude Security scan**

To get a pull request's code ready for scanning, the workflow first checks out the pull request's head SHA with `fetch-depth: 0` and `persist-credentials: false`. This step is marked as one to leave unchanged:

```yaml
- uses: actions/checkout@v5
  with:
    ref: ${{ github.event.pull_request.head.sha }}
    fetch-depth: 0
    persist-credentials: false
```

The next step is given `anthropic_api_key: ${{ secrets.ANTHROPIC_API_KEY }}` and runs the scan itself through `anthropics/claude-plugins-official/plugins/claude-security`, the GitHub Action of the Claude Security plugin for Claude Code.